A question of the form "what X is available" in Realize, whether about audiences, publishers, targeting metadata, conversion rules, time zones or CTA types, has a dedicated home in the Realize Plugin on the Claude marketplace. So does a request for an opaque ID. Both kinds of lookup are served by the plugin component called discovery.